A biomedical engineer once asked Claude for help with a circuit board layout, got something unusable and wrote off hardware design. The "Find the limit" lesson in AI Fluency for Scientists, a beta course on Claude Academy, includes a report that bears on her conclusion. Anthropic's science team said that earlier Claude models could not reliably lay out a circuit board. They tried again with a newer model and a short prompt for a speakerphone. Working in a circuit board company's design software, that model drew the circuit, laid out the board, designed the case and wrote the firmware. Engineers built the prototype, and it worked with no fixes to the circuit. Two caveats apply: the prototype was not validated or certified, and Anthropic has a commercial relationship with the company.